**After creating a Claude Tag allow rule, do I need a second request to see what it really permits?**

No. The create call returns the domain entry itself with defaults filled in. An allow entry sent with hosts only comes back like this:

```json
{
  "type": "bundle_domain",
  "id": "apr_01Tk7mWb4XcQ9dF2yLs8Vn3e",
  "bundle_id": "capp_011CZkZjLP1cWxj5EtMmdgbq",
  "match": {
    "hosts": ["status.example.com"],
    "ports": [443],
    "methods": ["GET", "HEAD", "OPTIONS"],
    "path_patterns": null,
    "condition": null
  },
  "action": { "type": "allow" },
  "read_only": false,
  "created_at": "2026-12-16T10:12:45Z",
  "updated_at": "2026-12-16T10:12:45Z"
}
```

Read `ports` and `methods` to see the effective limits; `path_patterns` and `condition` stay `null`. The entry's `id` starts with `apr_`, and `bundle_id` names the Bundle that holds it. This is the beta Claude Tag API, which only Claude Enterprise organizations can use.